Token usage and cost figures for a Claude Console organization and for a Claude Enterprise organization can be retrieved from identical endpoints, so the type of organization does not determine which endpoints to call. The API that serves both kinds of organization this way is Anthropic's Usage and Cost Analytics API, which is in beta.